**Does the way a connector is added change what it runs on?**

Whether someone finds an MCP (Model Context Protocol) server in Claude's listing of approved connectors or types in its URL by hand, the infrastructure underneath is shared. The two routes differ in Anthropic's involvement, with approval required for the first and no review for the second. The server found in the listing is a directory connector, and the one entered by URL is a custom connector.